# Briefing for Supervising Professors: The Memo Skill

**Subject:** `/legal-clinic:memo`, in the legal-clinic plugin of Anthropic's claude-for-legal repository

**What arrives on your desk.** The skill produces a scaffold in IRAC form (Issue, Rule, Application, Conclusion). A note in its template headed "What this memo is NOT" says the document is a scaffold rather than an analysis, and it places the educational value in filling in the `[STUDENT ANALYSIS]` blocks. In its words, "A memo where those blocks are still empty is a memo that hasn't been written yet."

**What the skill declines to do.** By its own statement it does not write the analysis, supply verified rules, reach conclusions or stand in for the student's conversation with you. Rule statements remain unverified until the student has researched them, and the Conclusion is deliberately empty.

**Where you come in.** Open Questions are divided into Factual (what the client has not yet told the clinic), Legal (what needs research, passed to the `/research-start` command) and Strategic (judgment calls for you and the student). The Strategic list is an agenda for your discussion and does not replace it.

**What to check first.** Suggested citations are tagged by origin. The skill holds that those marked `verify` are at greater risk of fabrication than tool-retrieved ones and should be examined first. It forbids stripping or collapsing the tags, calling them your fastest signal about which citations to verify.

**How a session ends.** Claude is told to finish with the next-steps decision tree defined under `## Outputs` in CLAUDE.md, adapted to what was just produced. Its five default branches (draft the X, escalate, get more facts, watch and wait, something else) are a starting point rather than a lock-in, and the lawyer picks.